Midway through a kitchen quote, a home-renovation estimator rewrites its system prompt to use metric units. The backend resends the stored conversation under the new prompt and receives a 400 error saying "bound to a different conversation".

The estimator uses message threads (Claude API beta, header `message-threads-2026-08-12`). There `system` and `tools` are set only at creation, so starting a new thread with the full conversation was correct. The trouble is the saved reasoning. On a model with preserved thinking, changing `system` or `tools` makes the conversation's existing `thinking` and `redacted_thinking` blocks invalid, and sending them can trigger this error.

The fix is to leave those blocks out of the new `"thread": {"type": "create"}` request. They must also stay out of any later replay, such as the one that follows a 404 `thread_not_found`. The cost is that the model answers without that earlier reasoning.